A fully qualified tool name identifies an MCP (Model Context Protocol) tool by both its server and its own name, joined by a colon:

```
ServerName:tool_name
```

Authors of Agent Skills, the instruction packages that Claude reads from a `SKILL.md` file, should always write MCP tool references this way. The full form guards against "tool not found" errors. If the server part is dropped, Claude might not locate the tool, and the risk is greatest when more than one MCP server is available.